Half-written show notes keep reaching listeners of a podcast-hosting service. Its Python worker marks an episode finished as soon as the `for event in stream:` loop runs out, and the logs show no exception.

A quiet loop exit proves nothing on Claude Managed Agents. The stream opened with `client.beta.sessions.events.stream(session_id=session.id)` can fail, and it can also close without any error while the agent's turn is still in progress. The worker has to treat both cases alike: open the stream again, and keep doing so until it has actually read the status that ends the turn.

That status is either `session.status_terminated`, or `session.status_idle` with a `stop_reason.type` other than `requires_action`. An idle event with `requires_action` means the session is waiting on the client, so the turn is still open. Only after reading a turn-ending status should the worker publish the notes.